**Worked example: a payment reminder in the email-agent demo**

The action-creator skill in the email-agent demo (part of the `anthropics/claude-agent-sdk-demos` GitHub repository, and intended for local development only) illustrates one-click actions with a made-up conversation about an overdue invoice. Two terms matter. An action template is a reusable operation defined in a TypeScript file. An action instance is that template with specific parameter values attached.

**The request.** The user writes, "I need to follow up on the ACME invoice".

**The search.** Before offering anything, the agent looks through the user's emails. It finds that Invoice #2024-001 is 15 days overdue.

**The instance.** With those details in hand, the agent creates an action instance:

```
{
  templateId: "send_payment_reminder_acme",
  params: { invoiceNumber: "INV-2024-001", amount: "$5,000", daysPastDue: 15 }
}
```

The object has two parts. `templateId` names the template to use, and `params` carries the values for this case: `invoiceNumber`, `amount` and `daysPastDue`.

**The button.** The user sees a button in the chat whose label spells out the operation: "Send payment reminder to ACME Corp for Invoice #2024-001". No email has gone out yet. Neither the existence of the template nor the creation of the instance runs the operation.

**The click.** When the user presses the button, the action executes using the values the agent filled in beforehand, and it sends the email.

**The confirmation.** The action returns "Payment reminder sent to ACME Corp".

The example shows the general rule of the demo's action system. A template stays idle after it is written, the agent turns it into an instance by supplying parameters suited to the user's situation, and the click in chat is what makes it execute.